**`paul_graham_essay.txt`, the sample data of the Claude Cookbook LlamaIndex RAG notebook**

`data/paul_graham/paul_graham_essay.txt` is the sample document in the Claude Cookbook notebook "RAG pipeline with LlamaIndex" (Python, March 1, 2024). It is a Paul Graham essay hosted in the run-llama/llama_index GitHub repository. The notebook creates the folder, then fetches the file with `wget`, and this text becomes what its retrieval-augmented generation (RAG) pipeline indexes and queries.

```python
!mkdir -p 'data/paul_graham/'
!wget 'https://raw.githubusercontent.com/run-llama/llama_index/main/docs/examples/data/paul_graham/paul_graham_essay.txt' -O 'data/paul_graham/paul_graham_essay.txt'
```